**My agent hangs waiting for every block to close. Doesn't each `tool_use` block get a stop event?** *I count starts and stops in the Claude stream and proceed when they balance.*

That count isn't guaranteed to balance. A streamed `tool_use` block can stay open, meaning that no `content_block_stop` event arrives for it. No block follows an open block, so there are no later blocks to wait for either.

Timing is also looser than your loop assumes: the input of a strict tool call might arrive all at once at the end of the call. Base the decision on the stop reason, which the Messages API delivers in `message_delta`. Run tool calls only when the stop reason is `tool_use`, and leave them unexecuted for any other value.